**Doesn't the managed settings file always win in Claude Code?**

*I assumed it was the final word. We deployed our LLM gateway URL and `apiKeyHelper` through it, yet on some machines they don't seem to take effect.*

The file isn't always the top authority. When an organization uses server-managed settings for Claude Code as well, those settings can take precedence over the managed settings file on the machine. In that situation, two values from the file can stop applying: `apiKeyHelper`, the command that fetches the gateway key, and `ANTHROPIC_BASE_URL`, the address that routes model requests to the gateway. Find out whether your organization has server-managed settings in place, because they are a possible reason the file's gateway values aren't in effect.